Where a Claude deployment runs changes which reporting API to call. A team on Claude Platform on AWS should skip the legacy Usage and Cost API entirely. A team on Claude Models on Google Cloud (Anthropic managed) can call that legacy API's usage endpoint but not its cost endpoint, and may read costs on the Claude Console's Cost page. For programmatic cost data on the Google Cloud offering, and for both usage and cost on AWS, the choice is the beta Usage and Cost Analytics API.